**I've reviewed plenty of integrations and I always start with the tool list. Which tools does the Melio plugin expose to Claude?**

The Claude marketplace listing for the Melio plugin, which connects a Melio bill-payment account to Claude, shows eleven tools:

- `melio_ap_query`
- `melio_ap_show`
- `melio_bills_manage`
- `melio_bills_upload`
- `melio_delivery_methods_manage`
- `melio_knowledge_base`
- `melio_organizations`
- `melio_payments_pay`
- `melio_payments_pay_batch`
- `melio_payments_review`
- `melio_vendors_manage`

Every name begins with the `melio_` prefix. Three of them start with `melio_payments_`, two with `melio_bills_`, and two with `melio_ap_`. When it comes to paying, Claude prepares each payment, and the user reviews and confirms it in Melio before any money moves.